**Q: Claude declined my request. Which model can pick it up, and do I resend it unchanged?**

Look both up in Claude Platform's Fallback models reference. A fallback model is one that takes over a request another model refused. The reference tells you which models can take over and what to change in the request when they do, so don't assume an unchanged resend is right.

Fast mode shows why. When you write your own retry of a request that set `speed: "fast"`, delete `speed` to run at standard speed. Keep it only where you have fast mode on the fallback model, along with any beta it needs.

The reference is at https://platform.claude.com/docs/en/build-with-claude/refusals-and-fallback/reference/fallback-models.